Code containing `files-api-2025-04-14` marks a Claude Files API integration for which Anthropic publishes migration steps. The Files API is the Claude API feature for uploading, downloading and referencing files in messages. The steps for migrating from `files-api-2025-04-14` are part of the Files API guide itself, located at `https://platform.claude.com/docs/en/build-with-claude/files.md`.